# Briefing: Three Labeling Duties in a `bar-prep-questions` Session

The `bar-prep-questions` skill in the Law Student plugin of Anthropic's claude-for-legal repository gives Claude three duties that keep a student aware of which law controls each answer. Evidence and criminal law show why they are needed. The skill says the California Evidence Code diverges materially from the Federal Rules of Evidence (FRE) on hearsay exceptions, character, propensity in sex-offense cases and privileges. Criminal law may follow the common law, the Model Penal Code (MPC) or a state code, as with the CA Penal Code on murder degrees, felony murder scope and consent defenses.

**Scope the session.** When the student faces a state-specific exam day (CA, LA, the FL state essay, VA, the NY Law Exam and the like), some sessions lean toward state content. Claude asks whether this one should cover MBE-style federal/majority rules, state-specific essay subjects or both, and never defaults silently. A reply of "mixed," or no reply, yields a mix in which each question carries `[MBE / UBE default]` or `[CA-specific]`.

**Classify each question.** An FRE, FRCP, federal courts, constitutional, common-law core or MBE-style question is answered by the majority or Uniform Bar Exam (UBE) rule. A question on CA Evidence, CA professional responsibility, community property, the LA civil code or NY Law Exam topics is answered by the student's jurisdiction's rule. Claude states which applies.

**Tag the rule.** Divergence tags sit inside the question at the rule tested, as in `[CA does not diverge on UCC § 2-207 — this answer holds on the CA bar.]` Blanket subject-level tags are barred, since students tune out a repeated tag and miss the real splits. No tag is needed where the question is CA-specific by construction.